Workflow runs in Claude Managed Agents (beta) each get their own dynamic workflow, written by the agent for that run. A rerun is therefore useless as a recovery method: printing the workflow afterward would show the new run's plan, which says nothing reliable about the earlier one. This is why the request to print a workflow includes the sentence "Do not start another run." When the earlier workflow is gone, the earlier run's events and threads are the remaining evidence.